Graham rolled out a Claude Desktop policy to forty laptops at a civil engineering office. The pilot laptop worked, but one surveyor's home directory on the Linux server filled with freshly uploaded program files anyway. He needs a way to tell which laptops picked up the change.

The policy sets `sshHostProgramsPreinstalled`, which is meant for SSH hosts with a preinstalled remote server and Claude Code, and a log line confirms it. Graham has the user quit and reopen Claude Desktop and connect to a host. With the key on, `ssh.log` in the device's logs directory contains this text:

```text
two programs preinstalled on SSH hosts
```

He looks for that line on each device, not only on the pilot. If Claude Desktop can't read a device's policy, it can upload both programs to home directories, as it does without the key.